The BILL integration for Claude has read-only access. It also runs as each signed-in user, so the data, access and permissions available through Claude are the ones that person already has in BILL. The marketplace listing puts it this way: "same data, same access, same permissions as BILL itself."